**`PyJWKClient` inside an async `verify_token`**

`PyJWKClient` is the PyJWT class that retrieves an authorization server's published signing keys, and it blocks while fetching them. The `verify_token` method of a Model Context Protocol (MCP) Python SDK server is async, so a direct call would hold up the event loop. Running `get_signing_key_from_jwt` through `asyncio.to_thread` keeps the blocking fetch off the loop. Here `self.jwks_client` is the `PyJWKClient` instance and `token` is the bearer token:

```python
signing_key = await asyncio.to_thread(
    self.jwks_client.get_signing_key_from_jwt, token
)
```